**Q: What does Greptile mean by "multi-hop" code review?**

Greptile, which builds AI agents that review pull requests, treats a review as an investigation and not a checklist. Multi-hop means the agent chooses each step according to what the previous one uncovered, as a skilled engineer does after noticing something unusual. Co-founder and CEO Daksh Gupta described the goal in Anthropic's case study: "We wanted to build a system where Greptile could be truly multi-hop and autonomous—where every step reveals new information, and the next step can be based on that information instead of following a rigid flowchart." The case study contrasts this with most AI review tools, which run through a fixed checklist.